**Usage and Cost Analytics API counts match the Console's approach**

For Linked billing in Claude Platform OAuth (a Beta Service that can change), the Usage and Cost Analytics API reports usage for each user profile, the record in your organization that represents a customer. It's the way to read that usage from back-end code instead of opening the User profiles page in the Claude Console. Counting follows the Console: requests that your customer pays for are included, and so are requests that you pay for. Calls require an Admin API credential.